**`scan_failed` on Update Plugin**

`scan_failed` is an `error_code` returned with HTTP 400 by Update Plugin (`POST /v1/organizations/plugins/{plugin_id}`), the Claude Enterprise Plugins API endpoint that sets a Plugin's served version. It applies when the organization has content scanning enabled and the requested version has `content_scan.status` set to `errored`, or `content_scan.assessment` set to `fail` or `unknown`. An assessment of `warn` does not trigger it; such a version is accepted.